The printed line `claude-sonnet-5-5 end_turn` combines two values: a model ID and a stop reason. It comes from this statement, placed after a Python loop that sends one Claude API request to `claude-haiku-5-5` and then, on refusal, to `claude-sonnet-5-5`:

```python
print(response.model, response.stop_reason)
```

Seeing Claude Sonnet 5.5 named there means that Claude Haiku 5.5 declined first. The `end_turn` value in place of `refusal` shows that the second model answered.